`output_behavior` is an option on dream creation in the Anthropic Go SDK, added in version 1.63.0 on 2026-08-10. It selects between two outcomes for a dream: creating a new memory store, or updating the input memory store in place. Dreaming itself had been supported in the Go SDK since version 1.57.0, released on 2026-07-10.